Priya leads infrastructure at a logistics company and wants Claude to find and rank the most valuable jobs in a repository that so far lives only on her laptop. She types `/big-bets cut our cloud bill` at the Claude Code prompt, and the run stops with `Your organization doesn’t allow this upload`.

The `/big-bets` command in Claude Code starts a cloud session in auto mode, and some runs need to upload the repository to get there. While the **Allow self-hosted environments** setting is on for an organization, a run that needs that upload is stopped with this message. Priya gets past it by making the upload unnecessary: she pushes the repository to github.com, installs the Claude GitHub App on it, and runs `/big-bets` again.